The `expires_at` timestamp marks the point where a Claude Files API file splits into an unusable part and a still-visible part. From then on, a Messages request that references the file fails before inference. Its metadata, however, remains readable at `GET /v1/files/{file_id}` for up to 30 days, showing a past timestamp, and the file keeps appearing in list responses over that window. To exclude expired files, code compares `expires_at` with the current time.